# Code review: a feedback classifier that leaves out its schema

A pull request adds a classifier built on the Claude Python SDK. It is meant to sort customer comments into categories so that later code can act on them. The submitted version defines a Pydantic model and never hands it to the API:

```python
from pydantic import BaseModel

client = Anthropic()


class Classification(BaseModel):
    category: str
    confidence: float
    tags: list[str]
    sentiment: str


feedback_text = "Great product, but the delivery was slow."
response = client.messages.parse(
    model="claude-sonnet-5-6",
    max_tokens=1024,
    messages=[{"role": "user", "content": f"Classify this feedback: {feedback_text}"}],
)
print(response)
```

**Comment 1: the approach is right.** Structured outputs, the feature that returns JSON matching a schema you send, suit this job. Category, tags and sentiment become fields the rest of the program can use.

**Comment 2: pass the class.** The schema has to be sent with the request. In Python, that means giving the `BaseModel` class to `client.messages.parse()` through the `output_format` argument.

**Comment 3: read the parsed value.** The structured result is available as `response.parsed_output`, so print that attribute.

```python
response = client.messages.parse(
    model="claude-sonnet-5-6",
    max_tokens=1024,
    output_format=Classification,
    messages=[{"role": "user", "content": f"Classify this feedback: {feedback_text}"}],
)
print(response.parsed_output)
```

**Comment 4: the model is supported.** Among Sonnet models, structured outputs work with `claude-sonnet-5-6`, `claude-sonnet-5-5`, `claude-sonnet-5` and `claude-sonnet-4-6`. If the team later tries Haiku, the supported choices are `claude-haiku-5-5` and `claude-haiku-4-5-20251001`.